Some Claude API functionality can be tested before it reaches general release, which gives Anthropic early feedback on it. Java code that wants such a feature has two things to do. The request has to name the feature by carrying its beta header, and it has to go through the beta part of the client, where most of these features live. In the Anthropic Java SDK, the header is added with `.addBeta()` while building the message parameters, and the request is sent with a call such as `client.beta().messages().create(...)`.